Telling a customer that a feature is being sunset, that something is delayed or that a problem can't be fixed calls for stating the news directly instead of burying it. An honest account of the reasoning belongs in the message, as does recognition of how this particular customer is affected. Alternatives or mitigation and a clear path forward complete it. This is the bad-news guidance in `/draft-response`, the skill that Anthropic's customer-support plugin uses to draft customer-facing replies.